**Q: I run a small team and keep hearing about Claude Tag. How do you actually use it, and is it a fit for a company our size?**

You use Claude Tag by adding @Claude to a Slack channel where your team's context already lives, adding connectors to tools such as GitHub or Linear, and then having the team assign and steer tasks together. On fit, Anthropic's "The Claude Tag guide for startups" (November 13, 2026) says Claude Tag is suited in many ways to how startups work. The guide describes startups as frequently working at a fast pace, with lean teams whose members wear many hats.